**The 20-block lookback in prompt caching**

Prompt caching on the Messages API searches for cached text only among the last 20 content blocks of a request. Each document is one block, and Claude's previous reply and the user's new question count toward the 20 as well. A request that adds 20 or more blocks leaves the previous turn's cached text too far back to be found, so the API caches everything again. Attaching 25 documents to one message is enough to cause this. A second `cache_control` marker on an earlier message fixes it.